**How `bypassPermissions` enters the `Shift+Tab` cycle**

`bypassPermissions`, the Claude Code permission mode that runs everything without asking apart from a few exceptions, isn't in the CLI's default `Shift+Tab` cycle. It appears after you start with one of these:

* `--permission-mode bypassPermissions`
* `--dangerously-skip-permissions`
* `--allow-dangerously-skip-permissions`
* `permissions.defaultMode: "bypassPermissions"` in user, `--settings`, or managed settings

The `--allow-` variant only adds the mode to the cycle and doesn't activate it. Use this mode only in isolated containers and VMs.